An engineer has two changes in mind for a machine-written file in Anthropic's Rust client library: a long new method, and a one-word tweak to an existing method's parameters. She expects the long one to be riskier.

The CLAUDE.md of anthropics/anthropic-sdk-rust says that what matters is where the lines go, not how many there are. New generator output is merged with hand edits, so an edit to a generated file survives regeneration but can conflict with it. Changing lines the generator writes, such as a method's parameters or how it builds the request, is likely to conflict the next time the spec changes. Adding a new file, a new method or a block in a method body is usually fine, even a large one.

When she resolves a conflict with a codegen push, she doesn't bring back code the generator removed.